The connector-neutrality rule of Anthropic's small-business plugin has one core statement: "Connectors in the same category are peers." A connector is the link between Claude and a business tool such as a ledger, a CRM or a mailbox. No skill in the plugin may label one connector in a category as the default, the primary, the one that takes precedence, the fallback vendor, the alternate or the lesser path. A skill names what the owner has connected and runs on that.